**How big a prompt can Claude Sonnet 5 take, how long can it answer, and is anything from Sonnet 4.6 missing?**

At its June 30, 2026 launch, Claude Sonnet 5 (`claude-sonnet-5`) supported a context window of 1M tokens and up to 128k output tokens. On tools and platform features it matched Claude Sonnet 4.6, with a single exception: Priority Tier was not available on Claude Sonnet 5. A workload that depends on Priority Tier with Sonnet 4.6 therefore loses it by switching. Feature parity also didn't mean identical request handling. On Claude Sonnet 5, manual extended thinking with `budget_tokens` and non-default `temperature`, `top_p` or `top_k` values returned a 400 error.